Hana works on a game engine and keeps several git worktrees of one repository, each a separate checkout folder for a different feature. Her history script points at one folder, yet it also prints conversations that took place in the sibling checkouts, and she suspects a bug in her path handling.

Her script is behaving as designed. It calls `listSessions()` from the TypeScript Agent SDK, and that function has a boolean option named `includeWorktrees` whose default is `true`. When the `dir` option is inside a git repository, sessions from all worktree paths are included in the result.

If Hana wants the combined view, she leaves the option alone. To turn the inclusion off, she passes `false`:

```typescript
import { listSessions } from "@anthropic-ai/claude-agent-sdk";

const sessions = await listSessions({
  dir: "/path/to/project",
  includeWorktrees: false
});
```